Before a Zoom bot can use Real-Time Media Streams (RTMS), its Zoom app must have RTMS features enabled and be subscribed to two events, `meeting.rtms_started` and `meeting.rtms_stopped`. A publicly accessible HTTPS endpoint receives the webhooks, and the RTMS SDK or a native WebSocket implementation handles the connections. Scopes are given as `meeting:read:admin`, `meeting:write:admin` (if triggering via API). These requirements make up the prerequisites of the RTMS bot guide in the partner-built Zoom plugin, from Anthropic's knowledge-work-plugins repository.